The AI fluency ecosystem is Claude Academy's name for three interconnected parts of a system: mindsets (beliefs about AI), skills (the ability to complete complex tasks with AI) and access (what people can use). It is not a rubric. It has no finish line, and no "good rating" exists for an organization to earn. Leaders responsible for AI fluency use it as a framework for setting their strategy.